**Q: If Claude already knows a common diagnosis code cold, does the ICD-10 coding skill let it skip the lookup to save time?**

No. The icd10-cm-skill, part of the healthcare plugin in Anthropic's anthropics/healthcare repository, turns clinical notes into ICD-10-CM diagnosis codes for a claim. Its Step 3 tells Claude to look up every diagnosis with the tools of the ICD-10 Codes connector, and it says in bold that this applies to "diagnoses you're sure you know." The reasoning is that code sets change every October, so a remembered code can be stale even when it feels familiar. The connector holds the current set, and the skill tells Claude to trust it over recall.